**`sandbox.network.allowedDomains` in the Claude Code HIPAA settings example**

`sandbox.network.allowedDomains` holds placeholder hosts in the HIPAA settings example from the anthropics/claude-code GitHub repository, where sandboxed commands reach only the hosts an organization lists. Before deployment, the placeholders are replaced with the organization's Git host and package registry. When either host is internal, it must be added to `NO_PROXY` and `no_proxy` as well. Otherwise the sandbox forwards those requests to the corporate proxy.